The "different external key" error comes up when attaching a customer-managed encryption key (CMEK) to a Claude workspace:

```text
This workspace already has a different external key attached.
```

It means that the workspace has a CMEK key already and that the key being attached is another one. Anthropic doesn't allow a workspace's key to be replaced. To use the other key, create a new workspace for it.